**Does a declined attempt use up capacity?**

It does. If `claude-fable-5` declines and `claude-opus-4-8` then answers, each attempt is counted against the limits of the model that ran it. When a later turn skips the requested model through sticky routing, only the fallback model's limits are touched. An attempt that never runs because a rate limit blocks it still counts as one request, though it uses no tokens. This is how rate limits work for server-side fallback (beta) on the Claude API.